**Questions from a reader of a modernize-assess report**

The `modernize-assess` command of the code-modernization plugin for Claude Code aims, in single-system mode, at a fact-grounded brief that a VP of Engineering could take into a budget meeting. The brief is `analysis/$system/ASSESSMENT.md`, with `$system` the system's name.

**Does the assessment say how long the work takes or what it costs?**
It does not. The Relative Scale section gives an index and KSLOC (thousands of source lines of code) so that the system can be ranked against others. Claude is instructed to state plainly that this is not a timeline or a cost, and to print no person-months, schedule, cost or date.

**The recommendation is Rehost. Which build command runs?**
None applies, because Rehost moves the system as is and changes no code. The commands `map` and `harden` and the `preflight` build check still show what the move must carry along.

**What if the recommendation is Replace?**
Replace means buying or adopting a product, which also changes no code, so it has no build command either. `extract-rules` turns the system's behavior into acceptance criteria for judging a replacement.

**Why might `REPORT.html` be out of date?**
The command finishes by refreshing `analysis/$system/REPORT.html`:

```
python3 "${CLAUDE_PLUGIN_ROOT}/scripts/build_report.py" $system
```

This refresh is only a convenience. When it fails, or `python3` is missing, Claude reports that in one line and continues without stopping.

**Which command comes after the assessment?**
The command names `/code-modernization:modernize-map $system` as the next step.